**Anthropic-schema client tools and slow work**

Anthropic-schema client tools, including bash, text editor, memory and computer use, can't be answered with `status: "running"` in the Claude API, so their calls can't be async. An agent that sends slow commands through one of them should get a custom tool for those commands, plus the wait tool:

```python
tools = [
    {
        "name": "run_tests",
        "description": "Run the test suite of one package. A run takes minutes.",
        "input_schema": {
            "type": "object",
            "properties": {"package": {"type": "string"}},
            "required": ["package"],
        },
    },
    {"type": "wait_20261101", "name": "wait"},
]
```